One million input tokens plus one million output tokens come to $60 at base rates on Claude Fable 5.1 ($10 + $50). Another Fable model bills those same token counts at $48 ($8 + $40). The cheaper option keeps the 1M-token context window and the 128K max output. It also keeps adaptive thinking always on, so the model decides how much to think, along with a default effort of `high` and a June 2026 reliable knowledge cutoff. That option is Claude Fable 5.2, the current Fable model.